In a Claude for M365 deployment managed from the Enterprise Admin Console, members sign in with a Claude account, yet the identifiers on their model requests include no account ID and no email address. That doesn't mean the member is always unidentified. With Microsoft sign-in, the token that the add-in sends to the organization's gateway or Foundry resource identifies the member.